**Why a garden planner's reasoning setting stopped working**

For months, a vegetable garden planner asked Claude to reason about sun, spacing and crop rotation before drawing up a bed layout. Its requests carried `thinking: {"type": "enabled"}`, the setting for extended thinking. After the developer switched to a newer model, each call to the Claude API came back as a 400 `invalid_request_error`:

```text
"thinking.type.enabled" is not supported for this model. Use "thinking.type.adaptive" and "output_config.effort" to control thinking behavior.
```

Extended thinking is not available on Claude 4.7 and later models, so all of them refuse the `"enabled"` type. The replacement is adaptive thinking, and `output_config.effort` becomes the setting that controls thinking behavior. The planner's request now includes:

```json
{
  "thinking": {"type": "adaptive"},
  "output_config": {"effort": "high"}
}
```